Summaries in `thinking` blocks from Claude Opus 5.6 and Claude Sonnet 5.6 depend on the reasoning reaching its end. The Claude API delivers a block's summary on these two models only after the reasoning in that block is over. A refusal, an error, or a limit such as `max_tokens` can cut the reasoning off first, and the block is then left with no summary at all. Streaming requests and non-streaming requests behave the same way in this respect.